A progress report is more useful than an agent that stops in the middle of an action. Getting claude-sonnet-5-5 to summarize what it has found as its tokens run low is one reason to give it an advisory budget for the loop. Other reasons are a predictable per-task ceiling on cost or latency, and a wish for the model to manage its own spend over a long-horizon job. In workflows with many tool calls and decisions ahead of the next human reply, the Claude API feature for these needs is task budgets, in beta under the header `task-budgets-2026-03-13`.